# Design note: where the user steers a Claude Cowork market sizing

Cowork, the workspace in Claude, runs a market sizing analysis from research through analysis to formatted deliverables. Although Claude does that work end-to-end, the user shapes the result at three points.

**The starting material.** A team that already holds research or company data can feed it in as the starting point. A team with none can let Claude work from scratch. Either way, the task covers the same span, from gathering information to producing finished files.

**The plan.** Cowork builds a research plan and displays it in the sidebar. The time to review it is before it runs, while no data has yet been pulled. Three things deserve a check: the segments, the geographies and the frameworks. A team sizing enterprise project management software in North America would confirm that the plan addresses the enterprise segment, stays within that region and uses the TAM/SAM/SOM framework (total addressable, serviceable addressable and serviceable obtainable market).

**The assumptions.** A finished Excel workbook reflects one set of inputs. A follow-up prompt can have Claude convert it into a sensitivity model, meaning an interactive workbook whose key assumptions the user can alter. Growth rate, market penetration and competitive capture are examples of such inputs, and changing them shows how the market size shifts across scenarios.

Judgment about the outcome also rests with the user. Claude surfaces data, and the person who asked for it cross-checks the bottom-up calculations against analyst reports and decides what the figures mean.